**Troubleshooting guide: Bundle Targets in the Claude Tag API**

A Bundle Target in the beta Claude Tag organization API stands for a Bundle's attachment to a Slack channel or a Slack workspace. A Bundle holds Plugins, repositories, credentials, and domains. Find the symptom below that matches your request.

**Attach Bundle returned 400.** Check whether the destination of `POST /v1/organizations/claude_tag/bundles/{bundle_id}/targets` was a group direct message. That kind of conversation takes no Bundle, and 400 is the documented response.

**You planned to set up a new channel by attaching a Bundle.** Attaching never sets a channel up. The channel or workspace has to be set up before the attach request.

**Get Bundle Target returned 404.** For `GET /v1/organizations/claude_tag/bundles/{bundle_id}/targets/{target_id}`, look at two documented causes. Either the `target_id` identifies a Bundle Target of a different Bundle, or the Bundle Target was detached.

**Detach Bundle returned 404.** Consider whether the detach had already been done. `DELETE /v1/organizations/claude_tag/bundles/{bundle_id}/targets/{target_id}` detaches the Bundle from the channel or workspace, and a repeat of the detach returns 404.

**An attachment is missing from the list.** `GET /v1/organizations/claude_tag/bundles/{bundle_id}/targets` (List Bundle Targets) shows only the channels and workspaces that the organization owns. A Bundle attached to something the organization does not own has no Bundle Target for it.

**You want the most recent attachment.** Look at the start of the List Bundle Targets response, since entries are sorted newest first by `created_at`.